**Measuring how much text Claude Code hooks return**

Hook outputs above the 10,000-character cap that Claude Code saved to a file are counted in `num_outputs_persisted`. Character totals are available too. The `additionalContext`, `systemMessage`, and `initialUserMessage` text that matching hooks return is summed in `additional_context_chars`, `system_message_chars`, and `initial_user_message_chars`, in that order. Stdout is summed in `stdout_chars`, which covers only the matching hooks that succeeded. Each of these attributes needs Claude Code v2.1.280 or later, and the OpenTelemetry event to query for them is `claude_code.hook_execution_complete`.